# How Advantage Solutions organized its Claude rollout, step by step

The retail services provider Advantage Solutions made two organizing decisions when it adopted Claude in 2026, one about governance and one about sequencing. These steps follow Anthropic's case study of the company.

**1. Give AI a central owner.** Advantage stood up an AI office. It reports into a CEO-sponsored steering committee of C-suite executives that meets regularly to review the AI portfolio. Bethany Miles, the Chief AI Officer, said the company needed "a central force" that was thinking about where it spent time and resources.

**2. Train the executive team first.** No one received Claude training before the executive leadership team did. CEO Dave Peacock gave the reason: "you can't ask an organization to transform if its leaders haven't done the work themselves."

**3. Move down one layer.** After the executives finished, the company ran a three-hour Claude session for the next tier of senior leaders. More than 150 senior executives and leaders, Peacock among them, were trained on Claude.

**4. Teach in levels.** Tenex, the AI transformation firm working with Advantage, helped design the pilot's curriculum in three parts:

- **101:** an orientation on chat.
- **201:** a module on Claude Cowork for multi-source workflows. Cowork gives Claude access to local files and lets it complete tasks autonomously, for non-technical knowledge work.
- **301:** a module on Claude Code.

**5. Pilot, then scale.** The executive-led pilot launched with 150 people. It validated Claude before the rollout grew to thousands of users across the company.